# Troubleshooting: attestation activities that look inconsistent

**Applies to:** the `org_security_control_attestation_updated` activity returned by the Claude Compliance API at `GET /v1/compliance/activities`.

An attestation is an administrator's recorded statement about a security control. This activity appears when an administrator records, changes, renews or clears one, and also when one ends automatically. The `control` string names the control concerned, for example "oauth_conditional_access", and `action` says what happened.

**An activity says `changed`, but the status is the same.** This is valid. `changed` means an administrator replaced the attestation, and the replacement may keep the same status. When `status` equals `previous_status`, the event is equivalent to a renewal.

**Fewer `renewed` activities appear than expected.** `renewed` marks an administrator saving the attestation again with the same status, but the same kind of save can be recorded as `changed` instead. Count both forms.

**An attestation ended and no administrator removed it.** Look for `lapsed`, which marks an automatic end. Removal by an administrator is recorded as `cleared`.

**The `lapsed` activity is later than the change that caused it.** The activity can come after the change that ended the attestation, so its time should not be read as the moment of that change.

**A change that could end an attestation has no `lapsed` after it.** Such changes were not always followed by this activity.

**The handler for `unspecified` never runs.** That value is listed with `attested`, `changed`, `cleared`, `lapsed` and `renewed`, but it is not used and no activity carries it. The remaining value, `attested`, marks an attestation recorded for a control that had none.